**Q: Can I drop the description field when extracting entities with Claude? Name and type seem like enough for a graph node.**

Keep it, because a later stage depends on it. In the Claude Cookbook guide "Knowledge graph construction with Claude", the extraction prompt includes this instruction:

```text
For each entity, write a one-sentence description grounded in this document. These descriptions are used later to disambiguate entities with similar names.
```

The later stage is entity resolution, where Claude clusters names that refer to the same real-world thing and reads the descriptions as context. The guide's example is "Armstrong — first person to walk on the Moon" and "Armstrong — jazz trumpeter". The two share a name but should not merge, and the description is what tells them apart.